Java schema classes for structured outputs in the Claude Java SDK have a minimum requirement: each class must define at least one property for the JSON schema derived from it. When no field or getter method can produce a property, a validation error occurs. That happens, for example, when the class has no fields or getters at all, when every `public` member carries Jackson's `@JsonIgnore`, or when the class depends on non-`public` members and none of them has `@JsonProperty`.